Full code files of 500+ lines with no truncation, instructions that held for a whole project after being stated once, and highly accurate tool-calling syntax in multi-step workflows were the strengths one coding platform found in Claude. It had compared leading proprietary and open source models and, by the account in Anthropic's case study, found Claude substantially better where it counted most. The study gives no Claude version. The platform that ran these tests was Emergent.